**What's the ceiling on effort for a Claude Managed Agents agent, and does it go next to `name` in the create call?**

The five levels are `low`, `medium`, `high`, `xhigh` and `max`. Effort isn't a sibling of `name`: in Claude Managed Agents (beta) it lives inside `model`, which you pass as an object rather than a plain model ID string. This Python example sets `high` on `claude-opus-5-6`:

```python
agent = client.beta.agents.create(
    name="Code reviewer",
    model={"id": "claude-opus-5-6", "effort": "high"},
    system="You review pull requests.",
)
```

The `effort` field takes either that level string or an object form, so `"effort": {"type": "high"}` is also accepted for the same level.